Where a repository is hosted determines which version-control MCP (Model Context Protocol) server the Claude Code Setup plugin's claude-automation-recommender skill suggests. GitLab hosting leads to GitLab MCP. A `.git` directory whose remote is on GitHub, combined with needs like referencing issues in commits, reviewing and merging pull requests, reaching GitHub Actions pipelines or automating tags and releases, leads elsewhere. To let Claude create issues, review PRs, check workflow runs and manage releases, the skill recommends GitHub MCP.